# Design note: pacing a Compliance API client against the shared budget

**Constraint.** The Compliance API permits 600 requests per minute for each parent organization. All `/v1/compliance/*` endpoints draw on that single budget, and so do all keys under the parent: Compliance Access Keys and the Admin API keys of every linked organization. A standalone Claude Console organization has no parent, so the 600 requests belong to the organization itself and are shared across its Admin API keys.

**Consequence.** Giving each worker its own key adds no capacity. A higher limit is something to request from an Anthropic representative.

**Pacing signal.** After the key authenticates, responses report the budget, which lets the client slow down before it is refused:

| Header | Meaning |
| --- | --- |
| `anthropic-ratelimit-requests-limit` | Requests allowed per minute |
| `anthropic-ratelimit-requests-remaining` | Budget still unused in the current window |
| `anthropic-ratelimit-requests-reset` | RFC 3339 time at which the window resets and the full budget returns |

Two kinds of response can describe their own limit in these headers: those from the Security posture endpoint, and those from the remote session list (sessions that run in the cloud) called with `order_by=updated_at`. The client should not assume those numbers refer to the shared budget.

**On refusal.** A 429 includes `retry-after`, a wait in seconds. It might extend slightly past the reset timestamp as a safety margin, and the client obeys `retry-after` when the two differ. An intermediary can strip the header; in that event the client backs off exponentially, beginning at 1 second and doubling to a ceiling of 60 seconds.

**Pagination state.** The client stores a new cursor only after a successful page. A 429 carries no data, so the previous cursor is reused for the retry.